# Worked example: getting two new Claude Code hooks running

Priya adds two hooks to a project. Hooks are commands that Claude Code runs on lifecycle events. One is a `PreToolUse` check on Bash calls in `.claude/settings.json`, and the other is declared in a skill's frontmatter.

She types `/hooks` to open the hooks browser and finds neither.

**The settings hook.** Claude Code normally notices edits to settings files automatically, so she waits a few seconds and looks again. The hook is still missing, which suggests that the file watcher missed the change. Restarting the session forces a reload, and the hook appears under `PreToolUse`.

**The skill hook.** The restart doesn't reveal it, because `/hooks` omits hooks from any skill that hasn't been invoked in the session. She asks Claude to invoke the skill, reopens `/hooks`, and sees it. Had it stayed hidden, her next suspects would have been frontmatter that didn't parse or one of the limits on skill hooks.

**The first failure.** On the next Bash call the transcript shows `PreToolUse:Bash hook failed`, which can mean that the script exited with an unexpected non-zero code. She reproduces it in a terminal:

```bash
echo '{"tool_name":"Bash","tool_input":{"command":"ls"}}' | ./my-hook.sh
echo $?  # Check the exit code
```

The code printed is non-zero, so she fixes the script.

**A teammate on Windows.** His message includes `blocking because Git Bash wasn't found`. On his machine Claude Code didn't find Git Bash, and the failed or timed-out hook blocked the tool call.